**Q: I mostly build test infrastructure and dev tooling for MCP, and I never touch the spec. Does that count toward moving up in the project?**

It does. SEP-2148, the Model Context Protocol's Contributor Ladder created 2026-01-15, lists code contributions as a recognized pathway to advancement. That pathway includes SDK development (TypeScript, Python, etc.), testing infrastructure, and tooling and developer experience, so your work falls within it.

Specification work is a separate pathway, alongside documentation, community building, and quality and security. All pathways can lead to Maintainer, though the specific scope of the role will align with your contribution type.